# Decision guide: which API reports on a Claude organization?

Three Anthropic APIs read information about a Claude organization, and each answers a different question. What they cover depends partly on the kind of organization: Claude Console (for building with the Claude API) or Claude Enterprise (for using Claude apps such as claude.ai).

**Is the question about tokens or money?** Choose the Usage and Cost Analytics API. It reports token usage and cost, and it covers Claude Console organizations and Claude Enterprise organizations alike.

**Is the question about Claude Code use, or about how people use Claude?** Choose the Analytics APIs. They report on one of two subjects: Claude Code use, or how people use Claude in Claude Enterprise.

**Is the question about recorded activity?** Choose the Compliance API, which reads an organization's activity records. In Claude Enterprise it reaches further and also reads chats and files.

| Question | API |
|---|---|
| How many tokens did the organization use? | Usage and Cost Analytics API |
| What did that usage cost? | Usage and Cost Analytics API |
| How is Claude Code being used? | Analytics APIs |
| How do people in Claude Enterprise use Claude? | Analytics APIs |
| What do the activity records show? | Compliance API |
| What do Claude Enterprise chats and files contain? | Compliance API |

The first two names are easy to confuse, since both contain the word "Analytics." The subject of the report separates them. Token usage and cost point to the Usage and Cost Analytics API, whereas Claude Code use and people's use of Claude in Claude Enterprise point to the Analytics APIs.